**I added a build server to our SSH allowlist in the admin console, but Claude Desktop still refuses it. What did I miss?**

Check the list on the computer. When `sshHostAllowlist` is set in both server-managed settings and on the computer, Claude Desktop v3.1623.0 or later requires a host to match each list. To allow a host, add it to every list you set.

Keep the lists identical, because users aren't always held to both:

- After each launch, until Desktop fetches server-managed settings, it can allow any host if the computer has no list.
- A user signed in to another organization or a personal account doesn't get your server-managed list.
- With `managedSourcesBehavior` set to `"merge"` in your highest-ranked source, Desktop combines the lists and can allow a host that only one has.